**Q: Getting "Can't read .mcp.json" when adding a project server. What triggers it?**

The `.mcp.json` in your current directory either isn't a regular file or is bigger than 2 MiB. Claude Code commands that read the project's `.mcp.json` exit in that case without reading it. Those include `claude mcp add` or `claude mcp add-json` with `--scope project`, and `claude mcp remove`. The full message is:

```text
Can't read .mcp.json: it isn't a regular file or is larger than 2097152 bytes. Fix or remove it, then run the command again.
```

Look at what actually sits at that path. Replace it with an ordinary JSON file in the project-scope format, or delete it, and then repeat the command.